`claude-lock.json` is the file in which `ant apply` records the agent ID, the environment ID and the agent's version for the CopilotKit finance assistant quickstart. The server reads it at boot. The anthropics/claude-quickstarts repository ignores the file, since every reader creates their own resources, but the quickstart's README says to commit it in a project of one's own.